**The MCP tunnel verification script**

The verification script for a Claude Enterprise MCP tunnel release runs in bash or zsh with cosign 3 or later. It loops over three digest references, echoes `Verified $REF` once both checks succeed for an artifact, and exits at the first failure.

```bash
(
  set -- \
    --certificate-identity-regexp '^https://github\.com/anthropics/(mcp-gateway|tunnel)/\.github/workflows/publish\.yml@refs/heads/main$' \
    --certificate-oidc-issuer https://token.actions.githubusercontent.com
  for REF in \
    us-docker.pkg.dev/anthropic-public-registry/charts/tunnel@<chart-digest> \
    us-docker.pkg.dev/anthropic-public-registry/images/tunnel-gateway@<gateway-digest> \
    us-docker.pkg.dev/anthropic-public-registry/images/tunnel-client@<client-digest>
  do
    cosign verify "$@" "$REF" > /dev/null &&
      cosign verify-attestation --type slsaprovenance1 "$@" "$REF" > /dev/null &&
      echo "Verified $REF" || exit 1
  done
)
```

Three such lines clear the release for deployment by those digests, and for copying to a private registry if you use one. With fewer, don't deploy it.